# Decision guide: four Organization API calls to check before sending

The Claude API's beta Organization endpoints include calls that have lasting effects or that are unavailable for certain objects. Two concern Plugins, and two concern RBAC Groups, which are groups of Users in the Claude Enterprise tenant.

**Do you want members on a different stored version of an organization-owned Plugin?**
Use `POST /v1/organizations/plugins/{plugin_id}`, which suits a rollback to an earlier version. Decide first whether you accept pinning, because this call pins the served version. Later API uploads will be kept in storage without changing what members are served, and there is currently no way to undo the pin through the API or in claude.ai.

**Do you want a Plugin gone?**
`DELETE /v1/organizations/plugins/{plugin_id}` permanently deletes the Plugin together with every version it holds, exactly as an administrator's deletion in claude.ai does. It works whether the organization or a member owns the Plugin, even a member who has left. Anthropic's guidance is explicit: "Do not delete a Plugin only because your pipeline did not create it: a member or an administrator might have added it in claude.ai."

**Do you want to rename an RBAC Group?**
`POST /v1/organizations/rbac_groups/{rbac_group_id}` updates the name. Consider where the group came from. If an identity provider provisioned it, its source type is `"scim"` and it cannot be modified via the API.

**Do you want to delete an RBAC Group?**
Send `DELETE /v1/organizations/rbac_groups/{rbac_group_id}`. For a `"scim"` group there is a second question: is a directory connected? While one is, the API cannot delete that group.